**When a gateway accepts a token for a subject outside your organization**

Suppose your gateway returns a 2xx status to a test token whose subject isn't your organization while you're connecting it in Claude Tag's Federated agent access. The correct reply would have been 401 or 403. Such a gateway has to be repaired before it's connected, and skipping the connection check is not an acceptable workaround for it. The part to repair is the gateway's subject check, which in this situation is either absent or incorrect.